An administrator who places company sign-in for an LLM gateway in server-managed settings, a per-user registry policy, or policy helper output will find that Claude Code ignores it. Only three locations count, all of them on the machine itself: the `managed-settings.json` file, the plist on macOS, and the HKLM registry on Windows. This placement rule applies to the Managed-scope key `inferenceIdpOidc`, which needs Claude Code v2.1.347 or later.